# Decision Guide: Keys, Packages and Model IDs in Claude Cookbooks

The CLAUDE.md file in the Claude Cookbooks repository (anthropics/claude-cookbooks) settles several choices that come up while writing a notebook.

**The notebook needs an API key.** Call `dotenv.load_dotenv()`, then read the key with `os.environ` or `os.getenv()`. Never commit a `.env` file.

**The notebook needs a new package.** Run `uv add <package>` or `uv add --dev <package>`. Editing pyproject.toml directly is ruled out.

**The notebook needs a Claude model ID.** Choose a current model and always write its non-dated alias:

- Opus: `claude-opus-5-5`
- Sonnet: `claude-sonnet-5-5`
- Fable: `claude-fable-5-1`
- Haiku: `claude-haiku-5-5`

A dated ID such as `claude-sonnet-4-5-20250929` is never used. The latest versions are listed at platform.claude.com/docs.

**The notebook calls Claude through Bedrock.** Bedrock IDs have their own format, and the right one depends on the route:

- *Bedrock's Messages-API endpoint.* Use the base Bedrock model ID: `anthropic.claude-opus-5-5` for Opus 5.5, `anthropic.claude-sonnet-5-5` for Sonnet 5.5, `anthropic.claude-fable-5-1` for Fable 5.1 or `anthropic.claude-haiku-5-5` for Haiku 5.5.
- *A global endpoint, which CLAUDE.md recommends.* Put `global.` in front of the base ID, as in `global.anthropic.claude-opus-5-5`.
- *An integration that only goes through InvokeModel.* Examples are `boto3` `invoke_model` and fine-tuning jobs. These take the dated form in place of the IDs above, for instance `anthropic.claude-haiku-4-5-20251001-v1:0`.